**The baseline score in code-based grading**

A baseline score is the result of running an evaluation once code-based grading, which checks generated code for format and valid syntax, has been implemented. As the Claude Academy course "Claude with Google Cloud's Vertex AI" explains, this number is not inherently good or bad. What matters is whether refining the prompt raises it, which turns prompt engineering progress into something measured quantitatively rather than assessed subjectively.